With CMEK (customer-managed encryption keys), responsibility is divided between the customer and Claude. The encryption key stays in the customer's key management service (KMS), while Claude stores a record that points to it. Each piece has its own delete action. Deleting the key in the KMS leaves Anthropic unable to recover the data that the key protects. Deleting the record is a separate step, done in the Claude Console, and it is allowed only while no workspace uses the key.